**Same dead token, two different status codes. Bug?**

*A customer's link to our app ended yesterday. Our logs show their token failing with a 403, then a 401, then a 403 again. I expected one consistent error.*

The mix is expected behavior. In Claude Platform linked billing, in beta on the Claude API, a connection is the record that ties a customer's Claude organization to one of your user profiles. Once it ends, every request using its access token can come back as either 401 `authentication_error` or 403 `user_profile_billing_not_authorized`, and the order isn't fixed.

Write your handler to accept both rather than waiting for a particular sequence. Keep in mind that a 401 can also mean the token merely expired or a refresh replaced it, so check whether the profile shows **Unlinked**.